By default, Claude Code merges MCP server allowlists from user, project, local and managed settings. An organization can have the first three ignored, so that only its managed `allowedMcpServers` list counts. Users keep the ability to block servers by adding `deniedMcpServers` entries to their user settings. The switch is a Boolean that works only in managed settings and starts at `false`: set `allowManagedMcpServersOnly` to `true`.